`client.Beta.Messages.New` fills a struct for you when its `OutputConfig` points at one. This beta pattern in the Claude Go SDK requests JSON outputs, Claude replies that follow a schema. The SDK generates the schema from the struct, transforms it, and unmarshals the response into the variable, here `contact` of your struct type `ContactInfo`.

```go
client := anthropic.NewClient()

var contact ContactInfo
_, err := client.Beta.Messages.New(context.Background(), anthropic.BetaMessageNewParams{
	Model:     anthropic.ModelClaudeOpus5_6,
	MaxTokens: 1024,
	Messages: []anthropic.BetaMessageParam{
		anthropic.NewBetaUserMessage(anthropic.NewBetaTextBlock("Extract the contact: Mei Tan (mei@example.com), Enterprise, wants a demo.")),
	},
	OutputConfig: anthropic.BetaOutputConfigParam{
		Format: anthropic.BetaJSONOutputFormatParam{Schema: &contact},
	},
})
```